A product strategist at an industry-specific software company is asked why the firm should build on another company's general-purpose AI. She looks for how a peer in a specialized market has framed the arrangement.

BlueFlame AI, which applies Claude to analysis for lean investment teams, views its partnership with Anthropic as crucial to realizing its long-term vision. In Anthropic's BlueFlame case study, COO and co-founder Henry Lindemann said, "The partnership between Anthropic's horizontal technology and BlueFlame's vertical application delivers the best of both worlds to clients." Horizontal refers to technology usable across many industries, while vertical refers to an application built for one field, here investment analysis. The case study says the two companies together are democratizing institutional-grade analysis capabilities, enabling lean teams to compete effectively in an increasingly sophisticated investment landscape.